An insurance-quote chatbot team on Azure is filling in the access rule that lets their app call the Claude API. They named their directory entry `api://` plus an ID, and they are unsure whether the rule should contain that whole string or just the ID.

In Workload Identity Federation (WIF), the Anthropic federation rule has an `audience` field, and it must always equal the `aud` claim of the Microsoft Entra ID token exactly. For v2.0 tokens, `aud` is the client ID of the audience app registration, the `<APP_ID>` GUID:

```json
"aud": "<APP_ID>"
```

So with v2.0 tokens the team enters the bare GUID, without the `api://` prefix of the identifier URI. They can confirm by requesting a sample token, decoding its payload, and copying `aud`. If `ver` in that payload is `1.0`, claim names and values differ from the v2.0 ones.